`tool_choice` and the model together set the size of the tool use system prompt, which the Claude API includes automatically when tools are provided. The values `auto` and `none` share one token count, and `any` and `tool` share a second. For every model with both counts listed, the second is larger; Claude Sonnet 5, for instance, uses 354 and 474 tokens. The counts assume at least one tool. If no `tools` are provided, a tool choice of `none` adds 0 system prompt tokens.